Prefetch, which saves an agent's first lookup by fetching the claim in advance, had a cost in the Claude latency optimization cookbook's test (November 2, 2026). It shortened p50 task time but delayed the first token in every model setting. The p90 time to first token rose from 0.65s to 0.92s on Opus 5.5 at low effort with fast mode, from 0.71s to 1.69s on Sonnet 5.5 at high effort, and from 0.82s to 3.39s on Haiku 5.5 at high effort. Prefetch therefore fits products measured on task time better than those measured on time to first token.